Longer and longer waits haven't helped a developer at a board game publisher. Reading Claude's setup works, but updating a credential in it returns `503` on every attempt, and so does adding a plugin.

These calls change a Claude Tag Bundle through the Claude Tag API, a beta for Claude Enterprise organizations only. A `503` is usually temporary, but one that doesn't clear is a signal to stop retrying. An organization that stores data outside the US gets a `503` whenever it adds a repository or plugin, or adds or updates a credential or domain entry. The developer should ask the Anthropic account team whether that describes this organization.

For a repositories request, a second cause is possible: a GitHub organization in the Bundle might block Claude's GitHub App. If neither cause applies, the developer contacts support.